Peer valuation multiples need both trailing and forward figures. Trailing data covers the Last Twelve Months (LTM): revenue, EBITDA, EBIT and net income. Forward data is the consensus estimate for the Next Twelve Months (NTM). Alongside these come each peer's revenue growth rate and EBITDA margin, its stock price, diluted share count and market capitalization, and its total debt and cash, collected for the enterprise value calculation, plus the enterprise value. This is the per-peer checklist in the Task 3 valuation workflow of the initiating-coverage skill, found in Anthropic's financial-services GitHub repository.